A warehouse app lets Claude create shipments through a strict tool named `create_shipment`, over a streaming Claude API request. The developer's loop runs the tool whenever the stream ends and a tool call was seen, then copies every block into the next request. One day a shipment is attempted with half its fields missing.

When a strict tool call is streamed, its content block can stay open with the input cut short. Seeing a call begin does not show that its input is complete. Two rules apply.

First, check the stop reason, the value that says why the response ended, and run the tool only when it is `tool_use`. Second, do not send an open block back in the next request.

Fine-grained tool streaming (`eager_input_streaming` set to `true`, which skips server-side buffering and validation) does not lift these rules. Even with it on, strict input can arrive in larger parts or all at the end.